# Troubleshooting: browser sessions in the Claude for Government Admin Console

**I was asked to sign in again for no obvious reason.**
Claude for Government release 2026.12.02.1 changed browser sign-in for the Admin Console and account pages. Anyone who held an older browser session had to sign in again once after that release.

**I'm a tenant administrator and the organization I had switched to is no longer selected.**
The cause is the same sign-in change in 2026.12.02.1. A tenant administrator who had switched to another organization needed to select it again, one time.

**A warning says my session is about to end.**
Release 2026.11.24.1 added this warning to the Admin Console and account pages. When the idle timeout is near, it includes a **Stay signed in** button. If the session ends anyway, signing in again brings you back to the page you were on.

**Our tenant shows a 24-hour idle timeout, but the default is supposed to be 12 hours.**
Both are correct. The default for **Session idle timeout** went from 24 hours to 12 hours in release 2026.11.24.1, but an existing tenant that was on the old default kept 24 hours as a saved value. It remains until an administrator enters another value or selects **Reset to default**.

**I selected Reset to default and the timeout got shorter.**
Since 2026.11.24.1, **Reset to default** gives 12 hours rather than 24.

**The Compliance API lists a timeout change that none of our administrators made.**
The saved 24-hour value that existing tenants received appears in the Compliance API as a change by Anthropic.